# Anatomy of Zoom's chatbot-nodejs-quickstart

Zoom's chatbot-nodejs-quickstart, as analyzed in the Team Chat samples reference of the Zoom plugin in Anthropic's knowledge-work-plugins repository, is an Express app started from `server.js`. EJS templates live in `views/`, and an `.env.example` file covers environment variables. The `routes/` folder holds `zoom-webhookHandler.js` for webhook events and `oauth-routes.js` for the OAuth flow. The `utils/` folder holds `zoom-api.js` (API helper functions), `zoom-chatbot-auth.js` (token generation) and `validation.js` (webhook signature verification).

A webhook is an incoming request that carries an event to the app. The quickstart's handler checks the signature before anything else, then reads `event` and `payload` from the body and branches on the event name:

```javascript
async function handleZoomWebhook(req, res) {
  verifyZoomWebhookSignature(req);
  
  const { event, payload } = req.body;
  
  switch (event) {
    case 'bot_notification':
      return handleBotNotification(payload, res);
    case 'interactive_message_actions':
      return handleButtonClick(payload, res);
    // ... more cases
  }
}
```

Token generation is a separate step. The app joins `CLIENT_ID` and `CLIENT_SECRET` with a colon, base64-encodes the result, and sends it as `Authorization: Basic <credentials>` in a POST to https://zoom.us/oauth/token. The request body is `grant_type=client_credentials`, and the chatbot token is the `access_token` field of the JSON response.

The reference draws five best practices from this sample: verify signatures on all webhooks, keep credentials in environment variables, use a modular route structure, handle errors with try/catch, and respond to a webhook immediately with status 200. The first three can be seen in the file layout, through `validation.js`, `.env.example` and the split `routes/` folder.